# Session Tokens for the Zoom Video SDK UI Toolkit

The Zoom Video SDK UI Toolkit is a prebuilt video interface for the web, and a session is joined with a JSON Web Token (JWT), a signed set of claims. The `ui-toolkit/web` skill, part of the partner-built Zoom plugin in the anthropics/knowledge-work-plugins repository, marks one rule as required: tokens are generated on your server, and the Video SDK secret is never exposed client-side.

Six payload fields are mandatory, according to the skill. `app_key` holds the Video SDK Key, `role_type` is 0 for a participant or 1 for a host, `tpc` is the session or topic name, `version` is always 1, and `iat` and `exp` are Unix timestamps for issue and expiration. A seventh field, `user_identity`, identifies the user and is optional.

The skill's example is a Next.js API route that uses the `jsrsasign` library:

```typescript
import { NextRequest, NextResponse } from 'next/server';
import { KJUR } from 'jsrsasign';

const ZOOM_VIDEO_SDK_KEY = process.env.ZOOM_VIDEO_SDK_KEY;
const ZOOM_VIDEO_SDK_SECRET = process.env.ZOOM_VIDEO_SDK_SECRET;

export async function POST(request: NextRequest) {
  const { sessionName, role, userName } = await request.json();

  if (!sessionName || role === undefined) {
    return NextResponse.json({ error: 'Missing params' }, { status: 400 });
  }

  const iat = Math.floor(Date.now() / 1000);
  const exp = iat + 60 * 60 * 2; // 2 hours

  const oHeader = { alg: 'HS256', typ: 'JWT' };
  const oPayload = {
    app_key: ZOOM_VIDEO_SDK_KEY,
    role_type: role, // 0 = participant, 1 = host
    tpc: sessionName,
    version: 1,
    iat,
    exp,
    user_identity: userName || 'User',
  };

  const signature = KJUR.jws.JWS.sign(
    'HS256',
    JSON.stringify(oHeader),
    JSON.stringify(oPayload),
    ZOOM_VIDEO_SDK_SECRET
  );

  return NextResponse.json({ signature });
}
```

Both credentials come from environment variables. A request that lacks `sessionName`, or whose `role` is undefined, receives a 400 "Missing params" error. Otherwise the handler stamps the current time in seconds, adds two hours for the expiration, signs with HS256 and returns `{ signature }`.